Pipeline coverage, as the business-pulse skill in Anthropic's Small Business plugin defines it, is weighted pipeline ÷ monthly revenue target. The target is marked in `thresholds.md` as something to confirm with the owner. Coverage of 2x the monthly target or more is green by default, 1–2x is yellow, and less than 1x is red.